# Help-desk briefing: questions about the Claude Office add-in

These answers draw on the README of Anthropic's claude-for-msft-365-install plugin, the admin tooling in the anthropics/financial-services repository.

**Can Anthropic bring back a user's lost chats?** No. Chat history sits in browser storage on the user's own machine, together with uploaded skills, MCP registrations, memory, and settings. Anthropic keeps no backup of this data and cannot restore it into the add-in.

**How can we see what is stored on a machine?** Run the plugin's export script without arguments, and it just prints what it found. Adding an output folder performs the export.

```bash
./scripts/export-addin-data.sh                       # macOS: list
(umask 077; ./scripts/export-addin-data.sh --out ~/claude-export)
```
```powershell
.\scripts\export-addin-data.ps1                      # Windows: list
.\scripts\export-addin-data.ps1 -Out "$env:USERPROFILE\claude-export"
```

**Could the scripts damage Office?** They are read only. Office's storage is read, and nothing in Office is ever modified, moved, or deleted. The only place the scripts write is the folder you name.

**Is the exported folder just conversation text?** It holds more than that. Sign-in credentials and connector tokens are exported as well, which is why the README says to "treat the output folder as a secret."

**What if the add-in will not connect or does not appear?** Those are deployment issues, and `/claude-for-msft-365-install:debug` is the command for them. It diagnoses connect failures, a missing add-in, and stale config.